A Monday launch can slip if you first touch DNS on Sunday night. When you publish an OAuth app for Sign in with Claude (beta), you may be asked to add a DNS record that proves control of the app's domain, and such changes take up to 48 hours to apply. The Claude Console lets you get ahead of that wait: set the homepage and fetch the record from the checklist on the app's page, in the step named **Prove your domain**.